Two alternatives cover needs that the Usage and Cost Analytics API's beta reports by project and project tag, a Claude Enterprise feature, aren't the best fit for. The spend by project or tag page in claude.ai admin settings (claude.ai/admin-settings/usage/projects) provides totals or a CSV file with no code, limited to the periods that the page offers. The Spend Limits API is the one to use for setting a spend limit on each member.